**Q: Which FDA numbers and dates does the clinical-trial-protocol skill put in a device protocol? And what if the device has no clearance yet?**

Under Regulatory Classification, the clinical-trial-protocol skill in Anthropic's healthcare plugin has Claude state the FDA class (I, II or III) with a rationale, plus the product code if known. The identifier depends on the regulatory pathway:

- 510(k): K-number and clearance date
- De Novo: DEN-number and classification date
- PMA (premarket approval): P-number and approval date

For an investigational device, the protocol states "Investigational device, IDE application submitted/pending", where IDE means investigational device exemption. The skill's README cautions that its protocols are preliminary and do not constitute official FDA or IRB determination or approval.